With a wrist injury limiting her typing, a developer in Lyon wants to speak her Claude Code prompts in French and see her sessions labeled in French as well. One key handles both. The `language` setting, which sets Claude's default response language, also determines the language for voice dictation and for auto-generated session titles:

```json
{
  "language": "french"
}
```

Dictation differs from responses in one respect. Responses work with any language name Claude can read, but voice dictation has a fixed list of supported languages, so she should confirm that hers is on it. If titles were her only concern, she might not need the key at all: with `language` unset, Claude Code writes session titles in the language of the conversation.